Server logs, proxies, and browser history all capture URLs, and the MCP authorization specification forbids putting access tokens in a query string. For those two reasons, a developer building a remote MCP server for Claude should take the API key or bearer token from a request header and never accept it in the URL. That rules out reading tokens from query parameters like `?apiKey=` or `?token=`.